A developer building an email-sorting service marks a short, fixed instruction block for reuse on the Claude API. Requests succeed, but costs stay flat and the reported usage shows:

```json
"cache_creation_input_tokens": 0
```

The prompt may be too short. Prompt caching stores the prompt prefix up to a `cache_control` marker, but only if that prefix reaches a minimum length. Below it, nothing is cached even with the marker present. No error is raised, and the zero above is the only sign.

The minimum depends on the model: it is 1024 tokens on Claude Sonnet 4.6 and 4096 tokens on Claude Haiku 4.5, for example. To diagnose the problem, the developer compares the token length of everything up to the marker against the minimum for the exact model the service calls.